A client tells a tax adviser's assistant that Tuesday morning no longer works and asks to push the meeting back to Wednesday. The assistant worries about dropping it onto a slot that is already taken in the adviser's GoHighLevel calendar.

The `move-or-cancel-appointment` skill in the Appointment Booking for GoHighLevel plugin, a MakeBox plugin for Claude, addresses that worry. It moves a GoHighLevel appointment to another time or cancels it, after approval, with a free time checked first.

The skill responds to wording such as reschedule, move, change, push back, postpone, cancel or call off. The assistant asks to push the meeting back to Wednesday, a free time is checked, and the move goes through after her approval. Had the client wanted to call the meeting off, the same skill would have cancelled it, also after approval.